Fewer round trips are needed when each page from the Claude Code Analytics API holds more records. Page size starts at 20 records and can be raised as far as 1000 through the optional integer `limit`. Even at the ceiling, a day with more than 1000 records spills onto further pages. Reaching those requires a cursor, an opaque token that the preceding response supplies in `next_page`. Copy that token into the optional string parameter `page` on the following request, as in `page=page_MjAyNS0wNS0xNFQwMDowMDowMFo=`.